**Worked example: one participant, two Anthropic Interviewer studies**

Dana subscribes to Claude Max and has Memory enabled. She completes a session with Anthropic Interviewer, the research survey tool on Anthropic's consumer products, in October 2026 and another in December 2026. Both were completed on or after September 29, 2026, so the terms below cover both.

*During the first session.* Dana is offered the option to make her interview publicly available, an option participants may be given. Publishing has risks, and she reads about them before agreeing. Her agreement means Anthropic may publish the interview to support open research and public understanding. Anthropic can still decide against sharing or publishing it, for example if it does not meet Anthropic's criteria.

*In later chats.* Because Memory is on, Dana's interview responses may be added to her Memory or used to personalize her future conversations with Claude, in line with the choices she made during the session.

*In analysis.* Anthropic may combine her responses with aggregated, privacy-preserving summaries of her Claude usage data. The purpose is to see how the perspectives she shared relate to the ways people use Claude, and the work is done by automated techniques that group related responses.

*After the second session.* Dana has now joined more than one study. Anthropic may analyze her October and December responses together to understand how perspectives shift over time.

*Afterward.* Anthropic may contact Dana about a transcript of hers, or to share published findings or insights from the research interviews she took part in.